Small audiences cost more per result, and an ad platform's own targeting usually does better than layers of filters built by hand. Those two points, according to Anthropic's small-business plugin, are why piling narrow interest filters onto a campaign does not pay off. The plugin's ad-manager skill puts the practice under "Not worth doing" in its Change Playbook, the file covering ad account changes and their approvals.